Contacts added to an Apollo.io outreach sequence need an email account to send from. Under the `sequence-load` skill of the partner-built Apollo plugin for Claude Code and Cowork, the choice depends on how many accounts are linked: a lone account is selected without a question, while several accounts are displayed so the user can name the sender. The list of linked accounts comes from the tool `mcp__claude_ai_Apollo_MCP__apollo_email_accounts_index`.